A real estate marketplace uses Claude to draft property listings. Its admin accepted the program terms an hour ago, and the developers keep asking in chat whether they can move on. Nobody knows what signal to look for, so one of them suggests guessing from API behavior.

On Claude Platform, the Claude Console shows the answer for Enterprise Frontier Safeguards (EFS, in beta). The admin opens the Programs page at https://platform.claude.com/settings/programs and looks for **Configure**. When **Configure** appears there after the EFS terms are accepted, the company has access.

What follows depends on what the marketplace uses. For EFS, the team continues by adding cloud resources. If it uses only Enterprise Data Controls, which the same terms cover, it needs no storage bucket of its own. If **Configure** is missing, the EFS setup guide lists the cases to check where it covers accepting the terms.